# A device-level `"merge"` that does nothing

An administrator can place `"merge"` in Claude Code's `managed-settings.json` file, OS profile, or `HKLM` registry policy and still find Claude Desktop's policy values missing from Code sessions. In Claude Desktop on third-party (3P) with the Claude API as inference provider, this happens if the organization that owns the credential has server-managed settings. By default, most keys in those on-device policies are ignored for as long as the server-managed settings apply. Keeping Claude Desktop's values then means editing the server-managed settings and giving `parentSettingsBehavior` the value `"merge"` there.